If the Claude model an application needs is missing from the Azure-hosted list in Microsoft Foundry, or a required feature works only on Anthropic's infrastructure, the deployment belongs on the other hosting option. That option includes every Claude model available on Microsoft Foundry. The cost of the broader coverage is the deployment type: US Data Zone Standard is unavailable and only Global Standard remains. The option is named Hosted on Anthropic.